**Q: Checking my understanding of Claude Tag: to make a Slack channel go back to inheriting one setting, I send that setting as null and leave the rest out?**

That is correct. Update Slack Channel in the Claude Tag beta API, `POST /v1/organizations/claude_tag/slack_channels/{id}`, is a partial update. A setting sent as null is cleared, and the channel then inherits it, while a setting you leave out stays as it was. The request is also all or nothing: if the API refuses any value, it stores none of the settings in that request. One kind of conversation is excluded, since a group direct message takes no settings and the update returns 400.